**Showing a changing clock without breaking the prompt cache**

An elapsed-time value differs on each request, which raises the question of whether it spoils caching for agents with long histories of tool results. Placement solves it: the line goes at the very end of the newest user message, and the content before it is normally a cache hit next time. The Claude Cookbook's Python recipe on multi-agent latency pressure and budgets pairs this tail placement with automatic prompt caching, enabled by the top-level `cache_control` on its Messages API requests.